`ClaudeLanguageModel(name:auth:)` creates the object that Claude for Foundation Models, a beta Swift package, uses as its entry point. `name:` takes a `ClaudeModel` value such as `.sonnet5` or `.opus5_5`, and `auth:` takes a credential such as `.apiKey(...)`.

```swift
ClaudeLanguageModel(name: .opus5_5, auth: auth)
```

The initializer additionally accepts `timeout`, `serverTools` and `baseURL`. When `baseURL` is left out, it defaults to `https://api.anthropic.com`.